Testing his new weather server, Kwame asks Claude for Desktop for a dozen forecasts in quick succession, including one for Accra. Some come back with "Failed to retrieve grid point data".

In the weather server from the Model Context Protocol (MCP) "Build an MCP server" tutorial, which relies on the US National Weather Service (NWS) API, this error usually has one of three causes: the coordinates lie outside the US, the NWS API is having issues, or the requests are being rate limited.

Each cause has a matching action:

- Verify that the coordinates are in the US. Accra won't work, as only US locations are supported.
- Add a small delay between requests, which addresses his rapid burst of questions.
- Check the NWS API status page to see whether the service itself has trouble.